Speaking to Claude in a language other than English does not by itself change the language of a voice conversation, because voice mode has no automatic language detection. The language has to be set by you, either by picking it in settings ahead of the conversation or by asking Claude to switch. Many languages are available in voice mode this way, with everything other than English offered as a beta.